# How to classify customer feedback with the Claude Python SDK

These steps use structured outputs, the Claude API feature that keeps Claude's reply in the shape of a JSON schema supplied by your request. The goal is to get a category, a confidence score, tags and a sentiment for one customer comment.

1. **Describe the result.** Write a Pydantic `BaseModel` subclass that lists the fields you want back.
2. **Send the request.** Call `client.messages.parse()` and pass the class as `output_format`.
3. **Read the answer.** The parsed result is in `response.parsed_output`.

```python
from pydantic import BaseModel

client = Anthropic()


class Classification(BaseModel):
    category: str
    confidence: float
    tags: list[str]
    sentiment: str


feedback_text = "Great product, but the delivery was slow."
response = client.messages.parse(
    model="claude-opus-5-6",
    max_tokens=1024,
    output_format=Classification,
    messages=[{"role": "user", "content": f"Classify this feedback: {feedback_text}"}],
)

print(response.parsed_output)
```

The user message only states the task and supplies the feedback. The shape of the answer comes from the `Classification` class, so the four fields arrive together from one call.

The code above names `claude-opus-5-6`. If your application is on a different Opus version, check it against the Opus models that support structured outputs: `claude-opus-5-6`, `claude-opus-5-5`, `claude-opus-5`, `claude-opus-4-8`, `claude-opus-4-7`, `claude-opus-4-6` and `claude-opus-4-5-20251101`. The last of these includes a date in its identifier.